Old scripts at a bike-share operator still mention a rider-notification address that was shut down. The developer wants Claude to recognize that address during cleanup, yet keep it out of the way when new code is being written. So far both versions sit tangled in one paragraph.

In an Agent Skill, the Claude Platform format in which a `SKILL.md` file carries instructions that Claude loads when relevant, the two belong under separate headings. The live approach goes under "Current method", and the deprecated one goes under "Old patterns", for instance inside a `<details>` block:

```markdown
## Current method

Use the v2 API endpoint: `api.example.com/v2/messages`

## Old patterns

<details>
<summary>Legacy v1 API (deprecated 2025-08)</summary>

The v1 API used: `api.example.com/v1/messages`

This endpoint is no longer supported.
</details>
```

The operator swaps in its own addresses and date. The layout supplies historical context while leaving the main content uncluttered.